Modular design, visibility into how agents decide, and human involvement at the points that matter: these are the three things a startup needs to plan for from day one once it takes on larger agent challenges. They are meant to be designed in at the outset of those projects. The list is Anthropic's, drawn from the part of its article "Building AI agents for startups" headed "Tackling the bigger challenges".